Keeping codebases, and the critical systems that run on them, easy to move to more modern architectures is the goal of a knowledge preservation process that Anthropic outlines. First the institutional knowledge in the legacy codebase is drawn out, next it becomes documentation people can understand, and then robust test suites support migration and Q&A. Anthropic says this stops the cycle from repeating. The tool teams use for it is Claude Code, as described in Anthropic's Code Modernization Playbook.